A code-review bot has already taken the savings that leave quality alone, such as caching and batching. The team is now willing to trade some intelligence for a lower bill, but doesn't know which setting to try first.

On Claude Platform, five levers set where a single Claude model sits between cost and intelligence: model choice, effort, re-running failures at a higher setting, budgets and caps, and an elapsed-time clock.

The starting point depends on one question. If the bot's model has a newer version, the team should test the upgrade first; in Anthropic's coding tests, most upgrades cost less per solved task, though a newer model can raise or lower cost per task. If no newer version exists, they should begin with an effort sweep, trying different effort levels on the current model with their own review tasks.